# Decision Guide: Who Has to Change Anything for SEP-1024?

SEP-1024, "MCP Client Security Requirements for Local Server Installation," is a Standards Track proposal for the Model Context Protocol (MCP), written by Den Delimarsky and created on 2025-07-22. It requires user consent before installation commands run. The work it creates depends on your role.

**You maintain an MCP client with one-click local server configuration.** The requirements are aimed at you. They are MUST-level security controls, and they apply before your client executes any command to install or configure a local MCP server. You need to update the local server installation flow, and you can do so in a new version without breaking existing functionality. Your users will begin seeing consent dialogs where there were none.

**You maintain an MCP server.** Existing servers remain unchanged. The proposal adds requirements for client implementations only.

**You work on protocol-level code.** Neither the core MCP protocol nor the wire format changes. SEP-1024 concerns client behavior, so it raises no protocol-level backward compatibility issues.

**You already have local MCP servers installed.** They continue to work normally. The consent mechanisms are required only for new installation flows.

**You need the binding wording of a requirement.** Use the current MCP specification and its changelog. SEP-1024 has reached Final status and is preserved as a historical record of the accepted design, which means that protocol changes made after finalization are not reflected in it.